Sometimes all of a thread's running work has to stop, for example when a user cancels a deploy and nothing on that thread should continue. A Claude Managed Agents session with async tools, a beta feature, has one event that does this. It ends all open scripts on the threads that it reaches, and the tool calls that were open on those threads are closed as well. That event is `user.interrupt`.